# Maintainer Briefing: Outside Pull Requests to Claude Code Action

**Scope.** This briefing covers the rules in the CONTRIBUTING.md of anthropics/claude-code-action for pull requests that come from forks and whose author does not have write access. Claude Code Action is a Claude Code action for GitHub pull requests and issues.

**Review comes before approval.** Read the changes first, and include any edits to workflow files and test scripts. Then select **Approve and run**. The button starts every waiting workflow. Later commits to the pull request can need a new approval.

**What the runs get.** GitHub gives these runs a read-only token and no secrets. The `ci.yml` workflow runs three things: the tests, the type check and the format check.

**How to read the result.** Any job that calls Claude shows as skipped. Examples are `claude-review.yml` and the jobs in the `test-*.yml` files. The guide notes that this status "doesn't mean they passed". The `test-*.yml` jobs run only later for this change, on `main` after the merge.

**Mentions have no effect.** Writing `@claude` on a pull request from a fork does nothing in this repository, because `claude.yml` skips its Claude job.

**A workaround to avoid.** Do not push the fork's commits to a branch in the repository in order to get a response. The guide's reason is that Claude then trusts those commits as yours, meaning the maintainer's own.